**What does the token verifier for an MCP TypeScript SDK v2 server have to do and return?**

An `OAuthTokenVerifier`, which you pass to `requireBearerAuth`, implements `verifyAccessToken(token)` and resolves to an `AuthInfo`. Check the token by JWT verification or by token introspection against your authorization server, and throw an `OAuthError` with `OAuthErrorCode.InvalidToken` when it is unknown or expired. On success, return `token`, `clientId`, `scopes`, `expiresAt` and `resource`, a URL built from the token's audience. `expiresAt` is required, since tokens without an expiry are rejected. Below, `verifyWithYourAuthServer` is a placeholder for your own check.

```typescript
import { type OAuthTokenVerifier } from "@modelcontextprotocol/express";
import { OAuthError, OAuthErrorCode, type AuthInfo } from "@modelcontextprotocol/server";

const verifier: OAuthTokenVerifier = {
  async verifyAccessToken(token): Promise<AuthInfo> {
    const claims = await verifyWithYourAuthServer(token);
    if (!claims) throw new OAuthError(OAuthErrorCode.InvalidToken, "Unknown or expired token");
    return {
      token,
      clientId: claims.clientId,
      scopes: claims.scopes,
      expiresAt: claims.exp,
      resource: new URL(claims.aud)
    };
  }
};
```